A freelance developer hooking Claude up to a candle maker's wholesale order system has no admin role in the company's claude.ai organization. He needs to write clear directions for someone who does, and decide what to attach.

On a Claude Enterprise MCP tunnel with your own certificates, an Owner or Primary Owner adds the certificate authority (CA). His message can say: go to **Organization settings > Tunnels** (https://claude.ai/admin-settings/tunnels) in claude.ai, open the tunnel's page, choose **Add certificate**, and add the attached file.

The attachment is `ca.crt`. It must come from a CA that is dedicated to the tunnel and meets the CA certificate requirements. The CA key stays out of the message, since it has to be kept secret. He should also ask the Owner to copy back the full fingerprint from the new row for comparison.